A GitHub Actions job can run Claude Code without a static Anthropic API key or Claude Code OAuth token by using a short-lived access token instead. The Claude Code CLI obtains that access token in exchange for the workflow's GitHub OIDC token, which the action retrieves, and the job has to be granted `id-token: write`. This method is called Workload Identity Federation, and it is one of the authentication options of the Claude Code Base Action, `anthropics/claude-code-base-action`.